A museum's audio guide has a "repair this script" button, and its designer wants a progress display. Which stages should it show between the click and the final message?

Anthropic's example of fixing a syntax error with the text editor tool on the Messages API gives a sequence to design around. In that exchange, `claude-opus-5-6` responds three times:

1. It calls `view` on `primes.py`, with `stop_reason: "tool_use"`, and the application returns the file's contents.
2. It calls `str_replace` to add the missing colon to the `for` line, again with `stop_reason: "tool_use"`, and the application makes the edit and confirms it.
3. It answers with `stop_reason: "end_turn"` and only a text block explaining what changed.

The display can label these stages reading, editing and summary. This is the order in one example, so the interface is safer following each response's `stop_reason` and command than counting to three.